**Q: We've had Claude Opus 5 on `low` effort answering questions about charts for a while, and it works okay-ish. Is there any measured reason to switch models?**

There is. On Chartography, Surge AI's 100-question chart-reading benchmark, Anthropic ran three models alone at `low` effort on Claude Managed Agents:

| Model at `low` | Score | Cost per chart |
| --- | --- | --- |
| Claude Opus 5.5 | 68.7 | about $0.03 USD |
| Claude Fable 5.1 | 62.5 | $0.15 USD |
| Claude Opus 5 | 49 | $0.16 USD |

Claude Opus 5.5 had both the highest score and the lowest cost, and Claude Opus 5 was last on both. Repeat runs of one configuration differed by up to 10 points on this benchmark, and the costs assume that the agent's system prompt and tools are already cached.